# Lecture notes: the conditions attached to Claude Platform eligibility ratings

A Yes or No in Anthropic's feature eligibility table often comes with a condition. These notes group four of them. ZDR means zero data retention, offered as Legacy ZDR and as Enterprise Frontier Safeguards (EFS ZDR, in beta).

**1. A condition on what is kept.** "Yes (qualified)" marks features that you can use under a Legacy ZDR arrangement even though they retain something. What they retain is a minimal, documented set of technical data. Your prompts and Claude's outputs are not part of it.

**2. A condition on what the feature is combined with.** Async tools on `/v1/messages` are the wait tool and tool results with `status: "running"`. Used without a message thread, they add no storage of their own. Message threads aren't ZDR eligible, and on a thread the thread's own retention governs the whole conversation, running calls included.

**3. A condition on where the data ends up.** OpenTelemetry export sends SDK spans directly from your environment to your exporter. After delivery, the service you chose holds the data, outside Anthropic, and its retention and access controls apply. The HIPAA rating is No, with one allowance: HIPAA organizations can export metadata.

**4. A condition on where the service runs.** Anthropic's Claude Managed Agents service runs sessions only in some workspaces in two situations: when the organization is under EFS ZDR, and when Anthropic Human Review is off. A team in either situation shouldn't assume that every workspace can run a session.